`get_weather` is an example tool definition for a streamed Claude Messages API request. Its `input_schema` is an object with one required string property, `location`. The Python SDK streams a request with this tool through `client.messages.stream()`, the same helper used for plain text.

```python
client = anthropic.Anthropic()

tools = [
    {
        "name": "get_weather",
        "description": "Get the current weather in a given location",
        "input_schema": {
            "type": "object",
            "properties": {
                "location": {
                    "type": "string",
                    "description": "The city and state, e.g. San Francisco, CA",
                }
            },
            "required": ["location"],
        },
    }
]

with client.messages.stream(
    model="claude-opus-5",
    max_tokens=1024,
    tools=tools,
    tool_choice={"type": "any"},
    messages=[
        {"role": "user", "content": "What is the weather like in San Francisco?"}
    ],
) as stream:
    for text in stream.text_stream:
        print(text, end="", flush=True)
```